An agency builds a real-estate chatbot on Claude Sonnet 5.5 under its own account, then hands the stored conversations to the client, whose account is unlinked. Requests succeed there, but the earlier reasoning is unused. Switching `prefix_mismatch_behavior` between `"error"` and `"drop_block"` changes nothing.

Claude Sonnet 5.5's `thinking` blocks, which hold its reasoning, stay with the account that produced them or one linked to it. When any other account sends one, Claude Platform drops it before the model sees it and the request still succeeds. Blocks from earlier models are unaffected by this rule.

The setting had no effect because it governs history edits, and this drop comes from routing between accounts. Keeping the reasoning requires that each conversation continue from the account that produced its blocks, or from a linked one.